Two colleagues building a wedding seating planner on Claude Opus 4.6 disagree. One wants to give the model a set token allowance for reasoning, and the other wants the model to judge the amount itself. Both versions of the request succeed, so testing for errors doesn't settle it.

Opus 4.6 is one of three models, with Claude Sonnet 4.6 and Claude Mythos Preview, that accept both of these `thinking` types in the Messages API. `"enabled"` is extended thinking, which is deprecated and runs against the required `budget_tokens`. `"adaptive"` lets Claude determine whether and how much to think. Where a model takes both, use `"adaptive"`:

```json
{
  "model": "claude-opus-4-6",
  "thinking": {"type": "adaptive"}
}
```

The adaptive type has no `budget_tokens` field, so the planner drops the allowance.